# Briefing: Reading the State of a Profile's Google-Managed Data Controls

**Scope.** This briefing covers the read side of the beta Claude API's data controls for user profiles, which apply to Claude on Google Cloud's Agent Platform.

**The call.** "Get Google-Managed Data Controls" is a `GET` request:

```
GET /v1/user_profiles/{user_profile_id}/providers/google/data_controls
```

Its response holds the profile's encryption keys and storage buckets, and it reports a status for each region.

**Status is regional and separate for each control.** The `cmek` control (customer-managed encryption key) and the `storage` control (customer-owned storage) each have their own status type for a region. They are `BetaGoogleManagedCMEKRegionStatus` and `BetaGoogleManagedStorageRegionStatus`. A client tells the variants apart by reading `type`.

**Plan for five variants, not three.** For storage, the variants include `BetaGoogleManagedStorageRegionNotConfigured`, `BetaGoogleManagedStorageRegionPending` and `BetaGoogleManagedStorageRegionActive`, and there are two more. The key control has matching not configured, pending and active variants, also with two more. Code that handles only those three states does not cover the whole union.

**Bucket-related objects.** The API defines `BetaGoogleManagedStorageBucket` for the bucket that a region has configured. Buckets go through verification, and `BetaGoogleManagedStorageFailedCheck` stands for one check that a verification attempt did not pass.

**Retired keys still need care.** `BetaGoogleManagedRetiredKey` represents a key that a region has retired. Retirement does not end the customer's responsibility right away: the key has to remain usable until the time given in `expires_at`.